# Decision guide: will this Claude model keep my prompt cache through a long conversation?

Prompt caching on the Claude Messages API reuses a prompt prefix as long as it still matches. Two model-dependent behaviors affect how well the cache survives an agent conversation, and each needs a separate check.

## Will the tools or instructions change partway through?

A mid-conversation system message is a `{"role": "system"}` entry appended to `messages`, which carries a change without touching the cached prefix.

- **The model supports these messages.** Tools can be added or redefined by sending the definition in a `tool_addition` block within such a message, leaving the top-level `tools` unedited. Send the `inline-tools-2026-09-15` beta header, and confirm that your platform accepts it. Some cases still produce a cache miss.
- **The model does not, as with Claude Sonnet 5.** You can migrate to a supporting model. Otherwise, edit the system prompt or tools. A system prompt edit invalidates the system and message caches, and a tool definition edit invalidates the entire cache.

## Will users type between tool calls while thinking is on?

Thinking blocks hold Claude's reasoning from earlier turns. Their fate depends on what the next user message contains.

| Next user message | Model | Result |
| --- | --- | --- |
| Only tool results | Any model using thinking | Cache stays valid |
| Other content | Claude Opus 4.5 and later Opus, Claude Sonnet 4.6 and later Sonnet, Claude Haiku 5.5, every Claude Fable and Claude Mythos model | Thinking preserved by default; cache stays valid |
| Other content | Any other model | All previous thinking stripped from context; cache invalidated |

Claude Sonnet 5 shows why both checks are needed: it keeps earlier thinking by default, yet it lacks mid-conversation system messages.